While writing a client wrapper for her team, Amara has the address of the Claude API call that produces a Verification Portal link for a customer. What she can't yet tell is how the request says what the customer is supposed to do after clicking.

That choice goes in the request body of the Create Action URL endpoint (`POST /v1/user_profiles/{user_profile_id}/action_urls`). The body has a parameter named `action`, of type `UserProfileAction`, which states the action taken by the person who opens the URL. It is an object with a `type` field rather than a bare string, so Amara's wrapper should nest the value:

```json
{
  "action": {
    "type": "enroll_end_user"
  }
}
```

With this value, the end-user whom the profile represents enrolls in a program.